**I want to benchmark as many Claude models as possible on long conversations where we compact and keep the thinking. Which platform should host the test harness?**

Pick the Claude API, Claude Models on Google Cloud (Google managed) or Microsoft Foundry (hosted on Anthropic). For compaction and preserved thinking, the Messages API beta that lets thinking blocks stay valid in turns kept after an API-written summary, these three have the broadest coverage and an identical set of nine models:

| Family | Versions |
| --- | --- |
| Claude Fable | 5.2, 5.1 |
| Claude Mythos | 5.2, 5.1 |
| Claude Opus | 5.6, 5.5 |
| Claude Sonnet | 5.6, 5.5 |
| Claude Haiku | 5.5 |

Claude Platform on AWS, Amazon Bedrock and Azure-hosted Microsoft Foundry each list fewer. Your harness needs the `compact-2026-09-04` beta header.